Tool calls that wait with no end in a Claude Managed Agents session (beta) can come from a gap in the client: its dynamic workflow loop handles permitted custom tool calls and ignores the ones paused for confirmation. Pauses arise from `always_ask`, and from `auto` when it reaches no determination. The fix must not be blanket approval, which converts `always_ask` into always allow; with nobody attending, the answer is a denial. Write a branch for every `agent.tool_use`, `agent.mcp_tool_use` and `agent.custom_tool_use` event whose `evaluated_permission` is `ask`.